**Who must not be started on zero data retention**

On the models covered by Anthropic's eligibility check, a company on Claude Platform must not begin zero data retention (ZDR) service for a customer lacking a direct agreement with it, even one named on Anthropic's eligibility list. The same holds for a customer that has the agreement but is neither on the list nor a match for criteria Anthropic approved in writing. A customer with the agreement plus either qualification is an eligible end customer.